**Controlling standing approval for tools that change data**

Marcus administers Claude Desktop on 3P (third-party) for a logistics company. He is comfortable with dispatchers permanently approving lookups, and he wants a separate control for tools that can create or edit shipments.

That control is `mcpWriteToolsAlwaysAllowEnabled`, labeled "Allow persistent approvals for write tools". It is a boolean available since version 19.9903.0, and it lets people pick "Always allow" for MCP tools that are not marked read-only. The key depends on the broader switch: while `mcpPersistentAlwaysAllowEnabled` is off, `mcpWriteToolsAlwaysAllowEnabled` does nothing. Marcus therefore keeps the broader key on and turns the write-tool key off:

```json
{
  "mcpPersistentAlwaysAllowEnabled": true,
  "mcpWriteToolsAlwaysAllowEnabled": false
}
```

Setting the second key to `true` would let dispatchers choose "Always allow" for those tools.